The Model Context Protocol (MCP) Authorization Interest Group discusses patterns, and it does not offer step-by-step setup for individual identity provider (IdP) products. End-user product configuration walk-throughs are out of scope. There is one distinction to keep in mind: vendor-reported constraints on what an authorization server or IdP can or cannot implement are in scope, counted as deployment experience.